`last_sync_ended_at` is an RFC 3339 string on items of the Anthropic Terraform provider's `anthropic_beta_plugin_marketplaces` data source. It records when the most recent synchronization attempt to finish did so, whatever its outcome. For a repository plugin marketplace on which no synchronization has run yet, it holds the time the marketplace was created. It is null for a plugin marketplace that is not synchronized from a repository.